When a Claude API request to remove a service account from a workspace fails with HTTP 400, one thing to check is whether the target workspace is archived, because archived workspaces produce exactly that status. A script that loops over many workspaces to remove one service account should expect a 400 for each archived one. The rule applies to `DELETE /v1/organizations/workspaces/{workspace_id}/service_accounts/{service_account_id}`, the beta organization endpoint named Delete Service Account Workspace Member.